**Briefing: Where data-consolidate Sits in Claude for Manufacturing**

**Role.** The data-consolidate skill joins a plant's exports and connector data into one dataset. It feeds `quote-build`, `daily-production-report` and every reporting skill in the Claude for Manufacturing plugin. Those skills read the consolidated dataset rather than the raw sources, so an error in the join makes them wrong in ways that are hard to debug.

**Position.** The plugin arranges skills into chains, and data-consolidate has a place in two of them:

- In Chain 1, "RFQ to quote," it is step 2, after `customer-inquiry-intake` and before `quote-build`.
- In Chain 3, "Morning plant pulse," it is step 1, and its output goes to `daily-production-report`.

**What quoting depends on.** Two tabs bear directly on quotes: `routings`, which holds a part's operations, and `operation_actuals`, which holds the times from closed jobs. With no routing connector and no routing file, the skill names `routings` as missing, since a blank tab would suggest that a part has no operations, and it applies the same rule to `operation_actuals`. Claude is told to state the consequence in a single line. A quote with no routings begins from closed-job actuals, and a quote with neither source begins from a geometry-derived or first-principles estimate.

**A check on actuals.** Very close agreement between jobs is not counted as good performance. When two work orders match to the hundredth of an hour per piece, the skill's backflush check applies, and Claude is told to flag `probable_standard` and show the reason.

**Measurement.** The skill's metric is described as enabling only. It moves no plant number by itself, and the test of it is whether the downstream skills can run.